Administering Zoom Phone includes changing phone account settings, updating user and group policies, and adding users in a batch. It also includes updating phone roles and handling their members and targets with APIs such as "Add members to roles" and "Add phone role targets", along with managing setting templates, alert settings, external contacts and directory backup routing rules. The Zoom plugin for Claude, in the anthropics/knowledge-work-plugins repository, lists these APIs under the classic OAuth scope `phone:write:admin`.